A drone-mapping firm runs self-hosted Claude Managed Agents on a Google Kubernetes Engine (GKE) cluster where another team's test runner also uses Agent Sandbox. The agents' owner assumes that converting stored records to the `v1beta1` API touches only her namespace.

The loop that re-stores objects as `v1beta1` covers the whole cluster, so other applications that use Agent Sandbox must have their objects migrated before it runs. For each of the four types, it lists objects in all namespaces and sends each an empty merge patch:

```bash
for type in sandboxes.agents.x-k8s.io sandboxclaims.extensions.agents.x-k8s.io \
  sandboxtemplates.extensions.agents.x-k8s.io \
  sandboxwarmpools.extensions.agents.x-k8s.io; do
  kubectl get "$type" -A \
    -o jsonpath='{range .items[*]}{.metadata.namespace} {.metadata.name}{"\n"}{end}' |
    while read -r namespace name; do
      kubectl -n "$namespace" patch "$type" "$name" --type=merge -p '{}'
    done
done
```

She fixes the cause of any refused patch and repeats the loop until every line ends in `patched (no change)`.